**Which tool names in Claude's Adaption plugin handle creating or changing datasets?**

Seven tools in the Adaption plugin for Claude create or transform datasets. `import_dataset` brings data in, and `run_dataset_adaptation` adapts it with Adaption's processing pipeline. `augment_dataset` adds synthetic rows, `translate_dataset` and `localize_dataset` rework rows for other languages and countries, and `combine_datasets` merges compatible datasets. `generate_dataset` produces a synthetic dataset. Alongside these sits `list_invent_domains`, which relates to Invent, the plugin's feature for generating synthetic datasets from a natural language description with no seed data.